A product manager at a fitness studio is writing the spec for live classes in the studio's mobile app. Her draft assumes that each class is an ordinary Zoom call, and she asks the engineering team whether that assumption holds when the video interface is fully custom.

According to the `zoom-video-sdk-react-native` skill in the partner-built Zoom plugin (anthropics/knowledge-work-plugins repository), it does not. The skill's first core note reads: "Video SDK sessions are not Zoom Meetings and use session tokens." A custom React Native video experience built on Zoom Video SDK runs as a session, which is a different thing from a Zoom Meeting, and joining it is token-based.

She should therefore write the spec around sessions and session tokens. The skill's Session Join Pattern, at `examples/session-join-pattern.md`, covers what it calls the "tokenized join flow."